Signs beside the tanks at a public aquarium need two friendly sentences per species. Claude wrote them in a bulk run, and the developer has a response object for each species in his Java code but has not found the sentences inside it.

In the Java SDK's Message Batches API support, the reply sits a few levels down. A succeeded result holds a message, the message holds a list of content blocks, and a text block holds the string:

```java
String id = response.customId();
response.result().succeeded().ifPresent(ok ->
    ok.message().content().forEach(block ->
        block.text().ifPresent(text -> System.out.println(id + ": " + text.text()))));
```

`response` is a `MessageBatchIndividualResponse`. The outer `ifPresent` runs only for a request that succeeded, the inner one only for blocks that contain text, and `text.text()` yields the words. Printing `id` in front ties each sign to its species.